The role named `anthropic-efs-<RoleDigest>-maintenance`, where `RoleDigest` is a 20-character value specific to your setup, lets Anthropic read and write objects under `slab/`, `media/` and `slab-manifest/`. It is an IAM role for Enterprise Frontier Safeguards (EFS, in beta) customer-owned storage on Amazon S3. It lists those three prefixes and `inventory/`, reads the inventory reports and the bucket's configuration, and can list unfinished multipart uploads anywhere in the bucket. Removing an object version is something it never does.